**How an MCP server answers Claude's first upload call**

Connectors that people add to Claude from the Connectors Directory can receive a user's files through File Uploads and Downloads (`io.modelcontextprotocol/files`), an experimental MCP extension that is expected to have breaking changes. In an upload, Claude calls the tool twice. The first `tools/call` carries the file's name, type, size, and digest, but no bytes, and the server has three possible answers.

The usual answer is an upload request: a result whose `resultType` is `input_required`, with `requestState` and a list of upload targets in `_meta`. It must not contain `inputRequests`, because Claude refuses an upload request that also asks for other input. An older form of the extension used the `resultType` `upload_required` and placed `uploads` directly in the result, and Claude accepts both forms.

The second answer is a refusal. When the server can't take the file, it returns `resultType` `"complete"`, `isError: true`, and a sentence in `content` that the user can act on. The server should also refuse a call in which two files share an `id`, or in which a file carries `data` that it doesn't accept.

The third answer skips the upload. A file whose `size` is 0 gets no target. If the tool's schema requires `digest` and the digest of that empty file doesn't match, the result has `isError: true`. When no file in the call needs a target, the server runs the tool and returns its result straight away.

The first call can arrive more than once. Each arrival gets a new target and a new `requestState`.